Omar wants a coloured light in his agency's dashboard showing whether an agent is busy, waiting, recovering or finished. So far he guesses from the gaps between replies. Claude Managed Agents on Amazon Bedrock (beta API) records these states as session status events, which the List Events endpoint can filter:

```
GET /anthropic/v1/sessions/{session_id}/events?types[]=session.status_running&types[]=session.status_idle&types[]=session.status_rescheduled&types[]=session.status_terminated&order=desc
```

- `session.status_running`: the session is active and the agent is working.
- `session.status_idle`: the agent has paused and awaits user input.
- `session.status_rescheduled`: the session is recovering from an error state and is rescheduled for execution.
- `session.status_terminated`: the session has ended.

With `order=desc`, the most recent event comes first. Termination follows either an error or completion, so Omar should not paint `session.status_terminated` as success by default.